Kwabena's error handler for plugin administration prints only the HTTP status. When a call to change a catalog's install default comes back 403, the log says nothing more, and he can't tell one failure from another.

The Update Plugin Marketplace endpoint of the Claude Enterprise Plugins API, `POST /v1/organizations/plugin_marketplaces/{marketplace_id}`, lists a specific error code: `sandbox_egress_restricted`, returned with HTTP status 403. The code appears in the response body as the value of `error.details.error_code`. Status alone is ambiguous, because trying to update a member's personal marketplace also yields 403. Kwabena should have his handler read `error.details.error_code` and log it next to the status. He also needs a fallback branch, since this method, like any other, can return the general HTTP errors too.